Unsupported features and nonstandard keywords in a JSON schema are what to take out when the Claude API refuses to accept it for structured outputs. Check the error for a nonstandard keyword that it names, and delete that keyword. For unsupported constraints, most SDK helpers are able to transform the schema. The status code for this kind of rejection is 400.